Minor findings that no longer show up in a code review on Opus 5.5 or Fable are hidden on purpose when the review runs below max effort. Version 0.3.352 of the Claude Agent SDK for TypeScript made that change to `/code-review`, together with a search for missed bugs. To see the hidden items, add `--include-pre-existing` or `--include-nits` to the command:

```
/code-review --include-pre-existing
```